**`isDesktopExtensionSignatureRequired` in Claude Desktop on 3P**

`isDesktopExtensionSignatureRequired` ("Require signed extensions") is a boolean managed-configuration key for Claude Desktop on 3P (third-party deployments), with a default of `false`, available since version 1.2581.0. It rejects desktop extensions that are not signed by a trusted publisher. Setting it to `true` has a wider effect on plugins: every plugin's `.mcpb` bundle stops, including the signed ones. Hooks continue to run but cannot check actions through a stopped server, and those actions go ahead by default.